**`timeout` for a started stream: request level versus client level (Anthropic Python SDK)**

`timeout` passed to `with_options()` on a streaming request changes how long the Anthropic Python SDK tolerates silence on that stream. By default, a stream that has started fails after 5 minutes without data, and `None` means no limit. Setting `timeout` on the client has a wider reach, because it changes the limit for non-streaming requests as well.

```python
stream = client.with_options(timeout=600.0).messages.create(
    max_tokens=1024,
    messages=[{"role": "user", "content": "Hello, Claude"}],
    model="claude-opus-5-6",
    stream=True,
)
```